An operations team froze a misbehaving deployment agent in the afternoon. That evening a disk problem forced them to bring the server's database back from the morning backup, and the agent they had stopped started working again.

This is a known limit of pausing on a self-hosted Claude Managed Agents server. A database restore loses any pause request that is newer than the backup. The same goes for a forced stop made after the backup was taken. With those gone, agents can work again.

Here the afternoon pause came after the morning backup, so the restored database had no trace of it. Before restoring, a team can compare the backup's time with the `paused_at` value in each agent's `status.paused_reason`, and with the times of any forced stops, to see which ones the restore would drop.